**Signing in before Anthropic's allowlist is updated**

Setting up the remote Microsoft 365 connector for Claude Desktop on 3P depends on an update to an allowlist that Anthropic maintains. An administrator or user who tries to connect before that update has happened will see sign-in fail. The remedy here is to wait until confirmation arrives that the allowlist has been updated. The message that identifies this situation reads:

```text
Client application is not authorized for this resource
```